**Retrieving a user's uploaded attachment**

A binary file that a user attached to a chat message is downloaded from the Claude Compliance API with `GET /v1/compliance/apps/chats/files/{claude_file_id}/content`. Its metadata arrives in the Get chat messages response: an `id`, the display name in `filename`, a `created_at` timestamp, a `mime_type` such as `application/pdf`, and an upload-time MD5 in lowercase hex under `md5`, which is null if no hash was stored. All of this is found in the message's `files` list.